**Pressing `Ctrl+C` twice in an attached background session**

`Ctrl+C` pressed twice on an empty prompt detaches you from a Claude Code background session you're attached to, provided Claude is idle. A self-paced `/loop` (one whose delays Claude chooses) that is waiting there keeps running, and its next iteration starts on schedule. Detaching this way without stopping the loop requires Claude Code v2.1.295 or later. To stop the loop instead, press `Esc` before you detach.